**Two parsing habits that fail on Security posture data**

*My Python code checks `"desired_state" in control` to see whether a Compliance API Security posture control has a recommendation, and it picks the latest `evaluated_at` with `max()` on strings. Anything wrong?*

Both checks are unreliable. Every field in a Security posture response is always present, and a field with no value is `null` rather than left out, so your `in` test is always true. Test the value instead.

Timestamps have either no fractional digits or six, so compare them as times, not as strings:

```python
from datetime import datetime

def parse(ts):
    return datetime.fromisoformat(ts.replace("Z", "+00:00"))

has_recommendation = control["desired_state"] is not None
latest = max(responses, key=lambda r: parse(r["evaluated_at"]))
```

Here `control` is one `controls[]` entry and `responses` is a list of parsed response bodies.